**Latency pressure**

Latency pressure, in the Claude Cookbook's Python recipe "Multi-agent teams under latency pressure and budgets", is one sentence saying that time matters. It goes at the end of the task prompt and at the end of every helper agent's brief. It accompanies the team's elapsed-time clock, a line such as `[elapsed 252s]` appended before each API call. Apart from that sentence the prompts are the stock ones. The aim is to make the team work faster. The recipe defaults to `claude-fable-5-1`, and the approach has not been fully tested on Claude Opus 5 and earlier models.